**Troubleshooting: `claude plugin eval` doesn't get to the first case**

`claude plugin eval` is the Claude Code command that scores a plugin against test cases. When it fails to get going, work through these checks.

**Claude Code is too old.** Plugin evals need v2.1.269 or later. Check the version, and upgrade if necessary:

```bash
claude --version
claude update
```

**Git is too old.** On a machine with git installed, the version must be 2.31 or later, and an older one makes the command stop before it runs any case. A machine with no git at all isn't affected, and the command runs normally there.

```bash
git --version
```

**The directory isn't a plugin.** The target has to be a plugin directory containing a `plugin.json` or `.claude-plugin/plugin.json` manifest, or else a skills-directory plugin. Run `claude plugin eval .` from the plugin root, where it picks up every case under `evals/`.

**The command is waiting for an answer.** In a directory that Claude Code doesn't yet trust, both `claude plugin eval .` and `claude plugin eval init` begin by asking `Trust this plugin directory?`. Type `y` to accept. Once the suite starts, a progress line appears as each run finishes, giving that run's score and every grader's verdict.

**The shell lacks your provider settings.** People who use Claude Code on Amazon Bedrock, Google Cloud's Agent Platform or Microsoft Foundry must launch the suite from a shell that exports the same provider variables as their normal sessions. Each eval run inherits those variables from the launching shell.